Reading memories, deleting them, redacting their versions and deleting the whole store all remain possible for a memory store in one permanent state. What that state blocks is attaching the store to new sessions, creating or updating its memories, and updating the store. The Anthropic Terraform provider's `anthropic_beta_memory_stores` documentation calls the step into this state archiving and says it is irreversible; the `archived_at` attribute records when it happened.